**Four mistaken beliefs about Claude for commerce, corrected**

Claude for commerce is an open-source reference blueprint, to be forked and adapted, for a shopping agent and a merchant agent on Claude. It includes implementations on the Messages API, the Claude Agent SDK, and Claude Managed Agents, along with a Claude Code plugin.

**"Every path can be pointed at Amazon Bedrock."** The option of Amazon Bedrock, Claude Models on Google Cloud (Google managed), Microsoft Foundry, or your own gateway comes with the Messages API and Agent SDK runtimes. The blueprint's Claude Managed Agents path runs on the Claude API.

**"We can't adopt it until we have every system it covers."** Configuration flags switch off the systems a business lacks. Once a system is off, its tools and its prompt lines drop out of the agent. A pilot can go smaller still by implementing search and product details and stubbing everything else.

**"Adding a flow sets up our CI testing."** The plugin command `/add-commerce-flow` does write evals, but those are the first cases for the one flow being added. The suite itself, with its runner and its replay gate for CI, comes from `/author-commerce-evals`.

**"The plugin only helps when I type a slash command."** Alongside its commands, the plugin carries six skills that load whenever a Claude Code conversation matches their topic. A discussion of prompt caching in your agent brings in the prompt caching skill. The other five deal with evals, trust and safety, merchant operations, UI as tools, and the architecture.